**Getting at comments, media and metadata in a .docx file**

Comments, embedded media, metadata, complex formatting and document structure in a Word file call for more than a text conversion. To reach any of them, Claude is instructed to extract the file into a directory and read the underlying XML:

```bash
python ooxml/scripts/unpack.py <office_file> <output_directory>
```

The docx skill, which Anthropic publishes in the resume-generator demo of its claude-agent-sdk-demos repository, calls this approach "Raw XML access".